**The `resources` array limits which skill files a host reads**

The `resources` array of a skill entry in SEP-2640 (MCP Skills Extension proposal, created 2026-04-23, Final) is a complete list of the skill's files, and it restricts reads. While a host is acting on a skill, which lasts from loading `SKILL.md` into the model's context until at least its departure, the host MUST resolve reads of the skill's files only to URIs in that array. An unlisted file counts as a change to the skill, so reading one MUST be treated as a verification failure equivalent to a digest mismatch.